**Q: Two fleets here, one on Claude Opus 4.8 and one on Claude Sonnet 5.5, both with open chats whose history was edited. Same risk when we point them at Claude Opus 5.6?**

The risk differs. The prefix check on Claude Opus 5.6 verifies that the system prompt, tools, and messages before a returned thinking block are unchanged.

For conversations moving from Claude Sonnet 5.5, Claude Opus 5.5, or Claude Sonnet 5.6, the check also covers thinking blocks from before the switch, so existing edits can fail it.

For conversations moving from Claude Opus 5, 4.8, 4.7, 4.6, 4.5, 4.1, or Claude Sonnet 5, an edit can fail the check only if the conversation already has blocks from a model with preserved thinking, such as Claude Opus 5.6.